**Claude's request and the sign-in request**

Claude's request and the developer's sign-in request are the two separate requests in signing in with Claude from a connector (beta). Claude's request goes to the developer's authorization server and asks for access to the person's account with that developer. The sign-in request happens inside it: the developer sends it to `auth.claude.com` to ask who the person is. The person approves the sign-in request on Claude's approval page.